**Q: What do I actually click on the day of an Agent Battle event, from doors opening to handing out prizes?**

For Agent Battle, Anthropic's Minecraft workshop on Claude Managed Agents, start by putting the cast view on the projector when doors open. The cast view is the page at `EVENT_URL/`, the root of your deployed event server, and it displays the join QR code and steps until people start scoring.

To begin play, go to the admin panel at `/admin`, click **Open window** and pick a duration. Scores only count while that window is open. During play the host has nothing to do, since the board and chat update live. At wrap-up, click **Close window**, which freezes the board for the prize ceremony.